The first token exchange for a laundromat chain's machine-fault explainer has just succeeded, and four fields are printed in the terminal. The developer, who calls the Claude API over plain HTTP, wonders which field to keep and where it goes.

This is the reply to a Workload Identity Federation (WIF) exchange at `POST /v1/oauth/token`, which turns an identity provider's JWT into Anthropic access. It follows the standard OAuth 2.0 token response of RFC 6749 §5.1. The credential is `access_token`, a short-lived Anthropic token that begins `sk-ant-oat01-...` and travels in a header:

```
Authorization: Bearer sk-ant-oat01-...
```

`token_type` is always the string `Bearer`. `expires_in` is an integer that counts the seconds until the token expires, so the client can use it to schedule the next exchange. The remaining field, `scope`, reports the OAuth scope that the matched federation rule granted.